**Setting up the new IdP and checking it with "Manage SCIM"**

"Manage SCIM" lets an administrator, where applicable, see which users have synced to the directory and confirm they're associated with the correct groups after a Claude or Claude Console organization's new identity provider (IdP) is set up. The setup itself follows the single sign-on (SSO) setup steps and configures one of two provisioning methods, JIT or SCIM, with group mappings enabled if needed. The goal is that all users are assigned in the new IdP with the correct groups for all connected Claude and/or Console organizations.